The model picker in Claude Desktop lists the models available to the signed-in Claude for Government user. When it is empty, nothing is wrong with the device's configuration. The fix starts with an organization owner, the administrator who manages the user's organization, who should check the user's seat tier and the models that tier includes. Once that check is done, restart Claude Desktop.